As a Claude Messages API request parameter, `container` is what attaches Agent Skills to a call. Agent Skills are organized folders of instructions, scripts, and resources that extend Claude. Inside `container` sits an array named `skills`, with one entry per Skill, and a single request may list no more than 20 entries. The request also needs the code execution tool in `tools`, since Skills run in its environment. In the Python SDK, the argument looks like this:

```python
container={
    "skills": [{"type": "anthropic", "skill_id": "xlsx", "version": "latest"}]
}
```